**Realistic fixtures for a mock server**

A developer at a board-game publisher is mocking the Compliance API to test a tool that reads and removes rule notes stored as text in Claude projects. She needs the right reply for a note that is missing.

These notes are text project documents, with IDs of the form `claude_proj_doc_...`. When the ID does not exist or the document has been deleted, the status is 404 and the type is `not_found_error`. The document content and metadata endpoints send:

```text
No project document found with the provided id.
```

`DELETE /v1/compliance/apps/projects/documents/{document_id}` sends a longer message:

```text
No project document found with the provided id, or it has already been deleted.
```

The mock should use these bodies for text documents only, since the error does not apply to project files. Test assertions belong on the status code and `error.type`, because message wording might change over time.